A developer who wants a custom real-time video session inside a Flutter app, built on the Zoom Video SDK, has to deal with the `flutter_zoom_videosdk` package, an event-driven architecture, the handling of a session's lifecycle and patterns for integrating with mobile platforms. Those four subjects are covered by one skill in the partner-built Zoom plugin for Claude, found in the anthropics/knowledge-work-plugins repository on GitHub. That skill is named zoom-video-sdk-flutter.